**`thinking` and `thinking_budget` in a model entry**

`thinking` and `thinking_budget` are fields of a `models.settings` entry, the per-model configuration in the settings file of a self-hosted Claude Managed Agents server. `thinking` is the thinking mode that the server requests for the model, and it takes one of two values, `enabled` or `adaptive`. `thinking_budget` is the thinking budget, measured in tokens, that the server sends with `thinking: enabled`.